**A server's elicitations are cancelled under load**

An MCP server that elicits, meaning it asks the client for an answer partway through a call, will see every such request cancelled while an MCP Inspector load test runs with `mcpdo tools/call --load`. The reason is that calls cannot be answered in the middle of a run. To stop the server from asking in the first place, open the mcpdo connection with `connect --elicit off`.